Twelve hours is both the default and the ceiling for tokens that AWS's token-generator libraries produce for Claude Platform on AWS. A token can expire earlier for two reasons: you requested a shorter duration, or the underlying AWS credentials run out first. If those credentials have one hour left, for example, the token cannot last beyond that hour. The smallest of the three limits caps the lifetime of the token, which is known as a short-term API key.